**Which models give Claude Code a 1M token window?**

*I don't want to trim my conversation, I want more room. What are my options?*

Pick a model with a 1 million token context window. In Claude Code, these support it:

- Fable models
- Sonnet 5 and later
- Haiku 5.5
- Opus 4.6 and later
- Sonnet 4.6

Availability of the extended context depends on your plan, so a model being on this list doesn't by itself guarantee access. There are also `[1m]` model variants that you can select. Keep in mind that a session on a 1M model can still compact, meaning summarize its history, well before reaching a million tokens, near 400K.